`confirm_routing` is a setting that the `/commercial-legal:review` skill reads under `## Review preferences` in the CLAUDE.md of Anthropic's commercial-legal (Commercial Counsel) plugin. It controls whether Claude confirms its choice of review skill with the user. The default is `true`, and a missing field is treated as `true`. The cold-start interview should ask about this preference, and the user can switch it to `false` as trust builds.

```markdown
## Review preferences

confirm_routing: true   # Set to false to skip routing confirmation and proceed automatically
```